Telling an Approve click from a Reject click in a Zoom Team Chat chatbot comes down to reading the value the developer assigned to each button. In the Zoom plugin's webhook guide (partner-built, in Anthropic's knowledge-work-plugins repository), the `handleButtonClick` function has `'approve'` and `'reject'` cases that each send a chatbot reply, a default case that logs `'Unknown action:'`, and a closing 200 response. It begins by unpacking the payload:

```javascript
const { actionItem, toJid, accountId, userName } = payload;

console.log(`${userName} clicked: ${actionItem.value}`);
```

The field it branches on, from the `interactive_message_actions` event, is `actionItem.value`.